**The Claude API rejected my External Storage request with `provider_not_allowed`. Is the bucket misconfigured, or is this about which cloud it's in?**

It is about the cloud. External Storage, in the Claude API's beta organization endpoints, is a bucket held in your organization's own cloud account. The HTTP 400 error `provider_not_allowed` means that this request can't use External Storage on that cloud provider. To learn the specific reason, read the error's message. The details object, `BetaProviderNotAllowedErrorDetails`, contains only the `error_code`. A bucket that fails Anthropic's verification checks gets a different code, `storage_verification_failed`.